Scope, clarify, carry out: this is the sequence recommended when Claude Fable 5 receives a task harder than what prior models would be given. First the model scopes the task. It then asks you clarifying questions. After that, Claude Fable 5 carries the task out itself. The sequence is part of Anthropic's advice to begin with work at the top of your difficulty range when adopting Claude Fable 5.